A touring band's logistics script gathers venue tech riders as PDFs, some saved locally and others fetched from the web. Its developer holds raw bytes in Python and needs a string that fits inside a request to Claude's Messages API.

A base64 source in a `document` block expects its `data` field to hold that string. Pass the bytes to `base64.standard_b64encode(...)`, then call `.decode("utf-8")` on the result:

```python
import base64
import httpx2

# Saved file, opened in binary mode
with open("rider.pdf", "rb") as f:
    pdf_data = base64.standard_b64encode(f.read()).decode("utf-8")

# Or a download, where pdf_url holds the file's address
pdf_data = base64.standard_b64encode(
    httpx2.get(pdf_url, follow_redirects=True).content
).decode("utf-8")
```

Either way, `pdf_data` goes into `{"type": "base64", "media_type": "application/pdf", "data": pdf_data}`. The file must be a standard PDF without passwords or encryption.